**Can I keep our plugins somewhere else on disk and just symlink them into org-plugins? And can a plugin link to a shared scripts folder?**

The first works, with a condition. If a plugin's folder inside the `org-plugins/` directory (the system-wide folder Claude Desktop on 3P loads organization plugins from) is a symlink, Claude Desktop follows it. Because the app treats that directory as admin-provisioned, the link's target, its contents, and the folders that hold it need the same protection as `org-plugins/` itself: only administrators should be able to modify them.

The second doesn't work. Inside a plugin, Claude Desktop skips any symlink that points outside that plugin, so a link to a shared scripts folder elsewhere is ignored.